For six weeks a neuroscience postdoc has failed to get a usable signal from her imaging setup, and the project depends on it. She cannot tell whether to keep adjusting it or try another route.

The Decision Tree Navigation skill in Anthropic's bio-research plugin offers a five-step framework for a major branch point like this. First, acknowledge the stuck point. Second, step to Level 2, the skill's name for strategic evaluation, and look at the work with fresh eyes. Third, consider what is newly possible in technology and knowledge. Fourth, generate 3 alternatives. Fifth, decide between troubleshooting more and pursuing an alternative.

The framework counters a failure mode that the skill calls "Stuck in Level 1," which is troubleshooting endlessly without reassessing the plan. The postdoc may still choose to keep troubleshooting, but she decides after comparing it with three other options.